Priya runs operations for a small logistics company. She wants Claude to read shipment files from the company's AWS account, and her first idea is to generate an access key and hand it over. Claude Tag has a better fit: an AWS role connection, where Claude signs in to an IAM role with a short-lived identity token and no access key is stored in Claude.

The console steps need an organization Owner or an admin with full Claude Tag management permission. Once the role exists in AWS, Priya opens **Federated agent access** under **Claude Tag** in the admin settings sidebar, goes to **Cloud roles**, and clicks **Connect an AWS role**. In **Role ARN** she enters a value like `arn:aws:iam::123456789012:role/ClaudeTag`. The role's name is used as the connection's name. Roles in AWS GovCloud (US) and AWS China can't be connected.